**We run Claude through Amazon Bedrock with Enterprise Frontier Safeguards set up. I assumed that unlocks the Cyber Verification Program. Am I missing a step?**

You're missing a requirement. On Amazon Bedrock, the Cyber Verification Program is usable only when your organization has a data retention exemption that covers it. Such an exemption is Anthropic's authorization to use Claude Fable or Claude Mythos models under Legacy ZDR. Enterprise Frontier Safeguards (EFS, in beta) on Amazon Bedrock is not enough alone to make the program available. Claude Platform on AWS is a different case, as the program does work with EFS there. If you have no qualifying exemption, your Anthropic account team can go over the options.